User profile requirements on Claude Platform include a conditional case. It covers end customers who don't get zero data retention (ZDR) from you on certain models and don't use an Anthropic program through your platform. For them, a user profile, the record that attributes Claude API requests to one customer, is required if Anthropic has told you that your platform must use user profiles. Ask your account team if you haven't been told or are unsure about part of your product. Without an account team, ask Anthropic support.